"SDK Key is disabled" (Error 3710) is reported by the Zoom Meeting SDK for Web when a key that previously worked now fails. The Zoom plugin's troubleshooting guide, in Anthropic's knowledge-work-plugins repository, attributes it to the app having been deactivated in Zoom Marketplace. The solution has two steps: go to Zoom Marketplace > Manage > Your Apps, then either re-enable the app or create a new one.